**`user_message_uuid` on results, by SDK version**

`user_message_uuid` echoes the `uuid` of the message a Claude Code turn answered. On TypeScript Agent SDK v0.3.265 or later, every result of a turn that answered a message you sent with a `uuid` carries it. Older versions have gaps:

- Before v0.3.265, the success result of a turn started by a regular message (no `isSynthetic: true`) lacked the field when the turn sent no API request or ended with a deferred tool call.
- Before v0.3.246, error results lacked it too.
- Before v0.3.216, no result had it.